# Troubleshooting: `claude plugin validate` stops at the manifest

**Symptom.** You checked a Claude Code plugin or marketplace (a catalog that Claude Code installs plugins from) with `claude plugin validate <path>` in the shell or `/plugin validate <path>` in a session. The output showed `Found N errors` and `Validation failed`, and the exit code was 1.

**What the validator opened.** The path decides which manifest is read. A plugin directory is checked through `.claude-plugin/plugin.json`, and a marketplace directory through `.claude-plugin/marketplace.json`. When one directory holds both files, both are read, although versions before v2.1.289 validated such a directory as a marketplace only. In marketplace output, a prefix such as `plugins[1] plugin.json → json: ...` gives the index of the entry whose own manifest has the problem.

**`File not found: <path>`**
Either the path doesn't exist or there is no manifest at it. Point the command at the root of the plugin or marketplace, which is the directory containing `.claude-plugin/`.

**`No manifest found in directory. Expected .claude-plugin/marketplace.json or .claude-plugin/plugin.json`**
The directory lacks a manifest under `.claude-plugin/`. Write one, or pass the correct directory.

**`Invalid JSON syntax: <parse error>`**
The manifest or `hooks/hooks.json` can't be parsed as JSON. Correct the syntax. A broken `hooks/hooks.json` is easy to overlook, because a session still loads the plugin, only without the hooks defined in that file, until the JSON is repaired.

**Confirm the fix.** Rerun the same command after each change, and stop when no errors are printed.